# Rollout checklist for multiagent orchestration in Claude Managed Agents

Multiagent orchestration lets the agent in one session coordinate with other agents and consult an advisor model. Work through these checks before releasing an agent that uses it.

**Release status**
- The feature is in beta regardless of which model the agent uses.
- It requires the beta header `managed-agents-2026-04-01`.

**Platform**
- It is offered on the Claude API, Claude Platform on AWS, Claude Models on Google Cloud (Anthropic managed) and Amazon Bedrock.
- A Bedrock deployment is limited to the `coordinator` type in the `multiagent` block. Neither `multiagent_20261001` nor advisor models can be used there.

**Data handling for `/v1/agents`, `/v1/sessions` and `/v1/environments`**
- Zero data retention (ZDR) does not cover the feature. The one exception is self-hosted Managed Agents under Legacy ZDR.
- A session is a stateful resource, so its transcript persists until you delete it.
- HIPAA eligibility is absent, and this holds for every Managed Agents sub-feature.

**Cutover from `coordinator`**
- Moving an agent to `multiagent_20261001` has no effect on sessions that were created earlier.
- Create a fresh session after the update, and verify the new configuration there.

**Backing out the advisor**
- To take the advisor away, update the agent with `advisor` set to `{"type": "disabled"}`.
- Do not rely on omission. Once an agent has the `multiagent_20261001` type, an update preserves the stored value of every setting that it leaves out, including `advisor`.
- That update can skip `subagents` and `workflows`, since both keep their stored values.